**The thesis step in AI Fluency for Scientists (beta)**

The writing exercise in AI Fluency for Scientists (beta) on Claude Academy moves to the thesis once an outline for the one-page memo is chosen. A thesis statement here means the one point the memo has to make. In the same chat, the writer asks Claude:

```
Propose a thesis statement for the memo, in one or two sentences. Don't draft anything else yet.
```

The writer then tells Claude what they agree and disagree with, until the statement says what they mean.